# Decision guide: keep or release the hold after a failed Linked billing refresh

Apps that use Linked billing (Claude Platform OAuth, beta) renew each customer's access token by sending a refresh token to `auth.claude.com`. Anthropic's Python refresh sample marks the stored record `on_hold` before it sends. When the first request fails, the function decides whether the refresh token is still safe to send later. It uses `httpx2`, the HTTP library that comes with the Anthropic SDK.

| Outcome of the first request | Verdict | Action |
| --- | --- | --- |
| `httpx2.ConnectError` or `httpx2.ConnectTimeout` | The token never left the process | Save the original tokens, re-raise |
| Any other `httpx2.TransportError` | Lost | Keep the hold |
| `503` with top-level `"type": "error"` and a `retry-after` header | Refusal | Release the hold, raise `httpx2.HTTPStatusError` |
| Any other `5xx` | Lost | Keep the hold |
| `429`, or a `4xx` other than `invalid_grant` | Refusal | Release the hold, raise `httpx2.HTTPStatusError` |
| Body has `"error": "invalid_grant"` | The token can't be used now | Keep the hold, raise `RefreshOnHoldError` |

**Lost** means that the refresh might have taken effect even though no usable answer arrived. Such a request gets at most one prompt second attempt.

**Refusal** means that nothing was revoked. Releasing the hold consists of saving the original tokens back to the secret store, and the exception comes from `response.raise_for_status()`. Waiting and sending again after a `429` or a `503` refusal is the caller's job.

A `503` needs both marks to count as a refusal. One with a `retry-after` header but no `"type": "error"` at the top level of its JSON body is lost, like a `500`.

For `invalid_grant`, the function also saves `hold_reason="invalid_grant"`, so the record shows later why refreshing stopped.